A QA tester at a real-estate company is preparing a test build of an iPhone app that offers video walkthroughs. He has set every configuration value he could look up, yet he can find no place to copy the pass that lets the app enter a session, and he wonders whether he missed a step.

There is nothing to copy. The Video SDK iOS reference in the Zoom plugin, a partner-built plugin in Anthropic's knowledge-work-plugins repository, lists `VIDEO_SDK_TOKEN` under "Runtime-only values". According to the reference, the token is generated backend-side and sent to the iOS app so that it can join a session.

Two required variables support that flow. `ZOOM_VIDEO_SDK_SECRET`, server only, is used for JWT signing of the token, and `VIDEO_SDK_TOKEN_ENDPOINT` names the token fetch endpoint that the iOS app uses. The tester checks those two settings instead.